A choir director uses a scheduling assistant on Claude Sonnet 5.5. Three inputs feed it: her own rehearsal rules, a sign-up document all forty singers can edit, and notes the app saved from earlier chats. The developer is moving such text out of the system prompt, since Sonnet 5.5 has preserved thinking and a changed `system` invalidates the `thinking` blocks after it. The plan is to paste all three into a user message.

On the Claude API, placement depends on what the user expects Claude to trust. The director's rules are a file she expects Claude to follow, so they can go in a user message. The shared sign-up document and the stored memory are text she wouldn't expect Claude to trust, so they go only in a `tool_result`. In each case the content is appended as a new message, leaving earlier turns untouched.